Developers who want participants in a browser-based Zoom Video SDK session to send each other custom commands can find a full working implementation in Anthropic's knowledge-work-plugins repository on GitHub. It belongs to the Zoom plugin, a Claude plugin kept under `partner-built/zoom-plugin`, and sits among that plugin's Video SDK Web examples under the name `command-channel.md`.